With an agent ID and an environment ID in shell variables, curl alone can schedule a Claude Managed Agents (beta) agent. The JSON body carries the IDs as plain strings:

```json
"agent": "$AGENT_ID",
"environment_id": "$ENVIRONMENT_ID"
```

The request also needs these header options:

```bash
-H "x-api-key: $ANTHROPIC_API_KEY" \
-H "anthropic-version: 2026-10-21" \
-H "anthropic-beta: managed-agents-2026-04-01" \
-H "content-type: application/json"
```

After `initial_events` (what starts each run) and a cron `schedule` are added to the body, it is posted to `https://api.anthropic.com/v1/deployments`, which creates the scheduled deployment.